`couldn't find remote ref` is a git message that changes what a Claude Code self-hosted runner reports when the `checkout` hook fails. The hook is the lifecycle script that replaces the built-in clone and fetch. For a repository the session pushes results to, a non-zero exit other than `108` normally shows the user the tail of the hook's stderr. If this message appears in roughly the last 4 KB of that stderr, the runner reports a missing branch instead. Self-hosted environments are in public beta on Team and Enterprise plans.